**Q: In Claude for Government, can I turn off Chat in Claude Desktop for a group while leaving Cowork on?**

You can flip the setting, but it may do nothing. Claude for Government release 2026.11.05.1 added a notice about this to **Claude Desktop home** in the Admin Console. The notice said that from November 10, 2026, on Claude Desktop 4.29.0 or later, turning off **Chat in Claude Desktop** has no effect for members who have Cowork. The same holds for turning off **Advanced file analysis in Chat**. The notice covers only members who have Cowork and are on Claude Desktop 4.29.0 or later.